Credentials for an MCP server reach a Claude Managed Agents run through the session, since the agent's MCP server declaration holds no authentication. They are kept in a vault, and the vault's ID is passed when the session is created. The field that takes it is the `vault_ids` array. Below is a body for `POST https://api.anthropic.com/v1/sessions`, sent with the beta header `anthropic-beta: managed-agents-2026-04-01`, in which `vlt_abc123` is the vault:

```json
{"agent": "agent_abc123", "environment_id": "env_abc123", "async_tools": {"type": "enabled"}, "vault_ids": ["vlt_abc123"]}
```